**When the memory setting doesn't send project memory to the account**

Switching a user's memory setting on in Claude Enterprise normally lets a migrated project's memory accompany the project to that user's Claude account, given that Anthropic has enabled memory migration and **Chat and Cowork unified** is on. In one kind of organization the setting is irrelevant, because memory of projects migrated from a cloud provider setup of Claude Desktop stays out of the account in both positions. That exception is the HIPAA-ready organization.